**`review-cases/` and `review-notices/` notifications in an EFS bucket**

`review-cases/` and `review-notices/` are the two S3 prefixes to watch in an Enterprise Frontier Safeguards (EFS) bucket on Amazon Bedrock. The bucket's holder, either the platform serving Claude or its end customer, should configure S3 event notifications for both. Holding the bucket and KMS key also makes that party the reviewer of Safety Cases, and the notifications are there so that no Safety Case goes unnoticed.